A brewery chain's ordering agent hands work to two other agents, and all three were configured to run inference in the US. When the developer, working in Java, sends the ordering agent a new model ID and nothing else, the call fails with a 400 error.

The setting involved is `inferenceGeo` (`inference_geo` on the API, `inferenceGeo` in Java and PHP, `InferenceGeo` in C# and Go). It sits inside an agent's `model` value in Claude Managed Agents (beta) and pins where inference runs. An update to a new model replaces that whole value, so omitting the setting normally removes the pin. An agent that lists other agents with the same pin is the exception: the API rejects the update with a 400 error instead.

The fix is to include the pin in the new `model` value:

```json
{"id": "claude-opus-5-6", "effort": "medium", "inference_geo": "us"}
```